`system` and `tools` can be changed for a conversation that runs on a message thread only by starting a new thread. Message threads are a beta feature of the Claude Messages API in which the server keeps the conversation and later requests carry just the new messages. Both fields are accepted on the create request alone, so the application sends the full conversation again with the new values and `"thread": {"type": "create"}`. Later turns then continue from the `id` of that new response.